Obscure or synthetic subjects protect a retrieval or tool-use eval from being passed by recall. When cases concern real, named entities, a model may answer from parametric memory, the knowledge it holds without any lookup, and never perform the retrieval or tool call under test. If an eval of a Claude API agent is meant to show that the model can do the work, its subjects must be unfamiliar or invented enough that recall alone does not carry the case.